An engineer who had just been handed her team's on-call tooling wanted to see what a complete incident conversation looks like, but she had no real outage at hand to read. She found one in the anthropics/oncall-kit GitHub repository, a reference implementation (not maintained) that puts Claude in an incident channel. The repository includes test-fixture threads such as `test-fixtures/corpus/threads/INC-2033.md`.

Its heading reads "INC-2033 — 2026-07-01 (FICTIONAL — test fixture)", so it records no real event. The chat-style thread opens with alerts-bot reporting `mq-depth` firing at 15:45. The responder, Dan Kovac, first guesses slow upstream CI and rules it out because pipeline durations are normal. He then investigates the `mq.depth` panel, the releases feed and the coordinator logs:

```
grep 'lease\|lock' coordinator.log
```

He finds the root cause, a retry storm, and fixes it by pausing retries. At +31m, metrics are back to baseline and he resolves the incident.